# Questions to Ask When Reading Someone Else's Python Tool Code

**Which SDK does the file import?**
Start here, because two decorators are easily mistaken for each other. `@mcp.tool` comes from the Model Context Protocol (MCP) Python SDK and generates the tool's JSON schema from the function signature. `@tool` comes from the Claude Agent SDK and is given the schema directly through an `input_schema` argument.

**The file imports `FastMCP`. Which SDK version does it assume?**
The line `from mcp.server.fastmcp import FastMCP` is version 1 code for the MCP Python SDK. FastMCP was renamed in version 2, where that import fails. The MCP tools lesson in Claude Academy's "Claude with Amazon Bedrock" course uses version 1, so code adapted from it carries the same requirement.

**What marks a well-written `@mcp.tool` function?**
Look for four things. Parameters carry type hints. `Field` is imported from pydantic and gives each parameter a description. Edge cases, such as an invalid document ID, have error handling. The tool's name and description state plainly what it does.

**An Agent SDK tool has no `Field` annotations. Is something missing?**
No. The Claude Agent SDK's `@tool` decorator looks to `input_schema` and does not expect pydantic annotations on the signature.

**Why do some `input_schema` values look so short?**
In Python, the Agent SDK accepts two forms. The short one maps parameter names to types:

```python
{"latitude": float}
```

The Agent SDK turns that dict into JSON Schema. The longer form is a complete JSON Schema dict, which is the one to use when a tool needs enums, ranges, optional fields or nested objects.